`RTMS_STATUS_CODE` is the Zoom RTMS enum of status codes, and its value 0, `STATUS_OK`, means success. The next seven codes each report something invalid: 1 `STATUS_INVALID_MESSAGE_TYPE`, 2 `STATUS_INVALID_RTMS_STREAM_ID`, 3 `STATUS_INVALID_SIGNATURE`, 4 `STATUS_INVALID_PAYLOAD`, 5 `STATUS_INVALID_EVENTS` for an invalid event list, 6 `STATUS_INVALID_EVENT_TYPE` and 7 `STATUS_INVALID_MEDIA_TYPE`. The RTMS data-types reference in the partner-built Zoom plugin for Claude defines these values.